An engineer building her own coding agent notices that it starts a long job well and then wanders into work nobody asked for. She wants to know how an established team handles this. Cognition CEO Scott Wu, whose company makes the AI software engineer Devin, told Anthropic that a lot of Cognition's engineering work goes into trajectory monitoring. He defined it as detecting when an agent is going off track and steering it back, since an agent has to stay focused over long horizons without drifting. Wu also described the earlier state of things. Before today's frontier models, he said, the primary failure mode was consistency: some trajectories worked, but output quality degraded over long contexts, variance was high, and agents weren't reliable enough to trust autonomously.